Some research projects outgrow what a seat offers on the Claude Team plan for scientists, the discounted Claude Team subscription for verified academic and non-profit groups. For ambitious work that needs that extra capacity, Anthropic runs a grant program called AI for Science. Researchers have to apply for it, and merit is the basis on which each application is reviewed.